Some of Greta's tool responses for a news archive run very long, and she wants a ceiling on their size. Her first attempt measures the array of articles before formatting, yet the replies that go out still exceed her target.

The mcp-builder skill's SDK v2 guide, in the anthropics/skills repository, recommends capping MCP tool responses with a `CHARACTER_LIMIT` and names 25,000 characters as a good default. Its complete example sets it at module scope:

```typescript
const CHARACTER_LIMIT = 25_000;
```

Greta's mistake lies in what she measured. The guide says to measure the text the tool sends, and not an intermediate value, because pretty-printing and the page fields add to the length too. The check belongs on the final rendered text, which the guide's own loop tests as `result.text.length > CHARACTER_LIMIT`.